Changes that span a Claude Console organization, as opposed to work within a single workspace, call for a broader login than the everyday one. The normal sign-in of the Claude Platform `ant` CLI is limited to one workspace. Someone who holds the admin role can instead sign in with a scope that allows organization-wide changes. That scope is `org:admin`, and a login that includes it is called an admin sign-in. Without the admin role, a person can't sign in this way.